To keep one Claude Code conversation in sync across devices, the session transcript has to be held on Anthropic servers. Zero Data Retention (ZDR) on Claude for Enterprise turns off features that depend on storing prompts or completions, so the feature that does this cross-device syncing, Remote Control, is unavailable to members of an organization with ZDR enabled.